Olu maintains a Windows utility that archives lectures held on Zoom. He ends a recording, gets a success code, and then wonders where the finished video is and when its location becomes known. The Windows Meeting SDK local recording example in the Zoom plugin (anthropics/knowledge-work-plugins) stops with `IMeetingRecordingController::StopRecording()`, and that call yields only a status.

```cpp
SDKError err = g_recordController->StopRecording();

if (err == SDKERR_SUCCESS) {
    std::cout << "Recording stopped" << std::endl;
    // Wait for onRecording2MP4Done callback for final file path
} else {
    std::cerr << "Failed to stop recording: " << err << std::endl;
}
```

After `SDKERR_SUCCESS`, the app has to wait for `onRecording2MP4Done`, the listener callback that fires when conversion to MP4 completes. Its signature is `onRecording2MP4Done(bool bsuccess, int iResult, const zchar_t* szPath)`, and the final file path arrives in `szPath`.